**Q: I've built a few chat apps, and I usually tweak things between turns. With the Claude API, what has to stay fixed once a conversation is under way?**

Keep three things the same during a conversation:

- Every message in the conversation's list, including Claude's replies
- The system prompt
- Any tools, which are functions that Claude can use

The reason is Claude's saved thinking. Replies can include thinking blocks, which contain Claude's thinking before the answer, and your app sends them back with the next message. Changing any of the three items means that thinking no longer matches the conversation. On some models, including Claude Opus 5.6, the API can then return a 400 error instead of a reply.